A reviewer on a language-exchange app is handed a pull request titled "update agent server config" and wants to know what to look for before approving the Kubernetes rollout.

For an upgrade of self-hosted Claude Managed Agents to 0.20.0, two checks on the copied values files matter, one for a loud failure and one for a quiet one. First, every copy, both the server values file and each sandbox values file, needs this line at the top level:

```yaml
release: 0.20.0
```

When it is missing, `helm upgrade` fails.

Second, the reviewer should search each copy for `image.tag`, `image.reference` and `image.references`. Any of them that is set must point to the newly built images. If one still names the old images, those keep running, and Helm can report success all the same.